A front-end developer finds that her AI-generated pages work correctly but look dull. Before giving up on the model, she asks what else can be changed to get better-looking results.

Rocket (Rocket.new), a platform that generates websites with Claude, worked on the same problem. According to Anthropic's case study, its engineering team ran hundreds of experiments to get high-quality visual output from Claude Sonnet 4.5. The engineers adjusted three things: system prompts (the standing instructions given to the model), context layers and research inputs. They took this route because switching to another model for design would have meant losing the code quality and comprehensiveness they had optimized with Claude.

The case study reports that within weeks Rocket was generating creative, animated and media-rich website designs with zero iterations required.